People drifted in and out of a long town hall, and the internal communications organizer wants to know the largest number present at any single moment. A total head count does not answer that. The Zoom plugin's usage-reporting guide, in Anthropic's knowledge-work-plugins repository, finds this peak concurrent attendance by turning each row of Zoom's participant report into two timed events:

```javascript
function calculatePeakConcurrent(participants) {
  const events = [];
  participants.forEach(p => {
    events.push({ time: new Date(p.join_time), delta: 1 });
    events.push({ time: new Date(p.leave_time), delta: -1 });
  });
  
  events.sort((a, b) => a.time - b.time);
  
  let current = 0;
  let peak = 0;
  events.forEach(e => {
    current += e.delta;
    peak = Math.max(peak, current);
  });
  
  return peak;
}
```

Every `join_time` adds 1 and every `leave_time` subtracts 1. Once the events are in time order, the running total is the number of people present, and its highest value is the peak.